A furniture retailer's shopping assistant calls a custom stock-lookup tool whenever a customer asks about availability. The developer's backend fetches the stock count, but the agent never continues, and the developer is considering pasting the number into the chat as if the customer had typed it. Claude Managed Agents has a dedicated event for this: `user.custom_tool_result` provides the result for a custom tool call.

A session blocked on that result is idle with `stop_reason: requires_action`. The backend should send the stock count as a `user.custom_tool_result` event to `POST /v1/sessions/{id}/events`, which in the Python SDK is `client.beta.sessions.events.send(session.id, events=[...])`. The pasted-text workaround would use `user.message`, whose job is to carry user messages. A third event, `user.tool_confirmation`, is also separate: it approves or denies a call that paused for approval.